**A chat bot that reports agent history**

The team behind a museum audio-guide app keeps a hand-edited list of agent revisions that is always out of date. A developer wants to replace it with a small chat bot that looks up the history on request, and the bot should have no power to alter anything.

On Claude Models on Google Cloud (Anthropic managed), the bot can call `GET /v1/agents/{agent_id}/versions`. The IAM permission for this route is `agents.get`, the same one that authorizes `GET /v1/agents/{agent_id}`. All three predefined roles (Admin, User and Viewer) hold it, so `roles/claude.viewer` granted on the Google Cloud project is sufficient.

That role also keeps the bot from writing. Creating an agent with `POST /v1/agents` needs `agents.create`, and updating one with `POST /v1/agents/{agent_id}` needs `agents.update`. Only `roles/claude.user` and `roles/claude.admin` include those two, so a Viewer attempting either receives HTTP 403.